Comparative latency is a rating of a Claude model's speed relative to the current lineup. Claude Fable 5.2 and Claude Opus 5.6 are both rated Moderate, Claude Sonnet 5.6 is rated Fast, and Claude Haiku 5.5 is rated Fastest. The rating is a comparison between models, and the actual latency of a request depends on three things: prompt length, output length, and thinking effort.